A clinical professor checking on queued student work needs to know how many items are pending, how many hours the oldest has waited, and which are deadline-sensitive. The summary gives those numbers first, then lists deadline-sensitive and standard items in tables with columns for ID, type, client, student, why flagged and waiting. A by-student section helps spot heavy queuers and students who might need a check-in. Opening a single item brings up the full content, the flag reason and student notes. In Anthropic's legal-clinic plugin, the summary is the "What's waiting" view of the `supervisor-review-queue` skill.